**Timeline: the checks around the start of a corporate-legal setup**

The cold-start-interview skill of the corporate-legal plugin, published in Anthropic's claude-for-legal repository, gives Claude several checks tied to particular points in a setup run.

**Before proceeding: migrate an older profile.** The plugin has an old cache path, `~/.claude/plugins/cache/claude-for-legal/corporate-legal/*/CLAUDE.md`. When a populated CLAUDE.md, meaning one with no `[PLACEHOLDER]` markers, sits there and none exists at the config path `~/.claude/plugins/config/claude-for-legal/corporate-legal/CLAUDE.md`, Claude is to copy it forward and tell the user what was migrated.

**Before the orientation: check the install scope.** A working directory inside a project, and not the user's home directory, triggers a single warning that the plugin may be project-scoped and so able to read only files in that directory. The user must confirm one of two paths. One is to continue with project scope and move files into that folder. The other is to pause and reinstall user-scoped, as QUICKSTART.md describes. In the home directory the check is skipped without comment.

**At the company questions: use or create the shared profile.** The claude-for-legal plugins share `~/.claude/plugins/config/claude-for-legal/company-profile.md`. If the file is present, Claude reads it and shows a one-line confirmation, and a confirmed profile lets the interview go straight to the plugin-specific questions. If the file is missing, Claude asks the company questions after the orientation and fork, writes the answers following `references/company-profile-template.md` in the plugin root, and says: "I've saved your company profile — the other legal plugins will read it and skip these questions."